A board-game café runs a rules referee on the Claude API. Caching and prompt cleanup are done, the bill is still too high, and the owner's first idea is to drop to a cheaper model.

A smaller step comes first: lowering effort. On models that expose an effort parameter, `output_config.effort` scales how deeply the model thinks and how far it goes with tool calls, while the model itself stays the same. The developer confirms that the current model has the parameter, then replays the same rules questions at each accepted level, varying only this part of the request body:

```json
"output_config": {"effort": "low"}
```

Effort is a tradeoff, since it exchanges capability for cost, so pass rate and mean cost are compared on the café's eval. Model choice is considered after that sweep. For a model without the parameter, this lever does not apply.